**I'm impatient and mostly want the finished report. If I skip straight to the last step of the initiating-coverage skill with nothing else done, what will I see?**

Expect a failed verification instead of a report. The initiating-coverage skill in Anthropic's financial-services repository includes an example dialogue for this case, in which the user writes "Use initiating-coverage, Task 5 for Tesla" with no earlier work in place. Task 5 is report assembly. In the example, Claude checks Task 1 (company research), Task 2 (financial model), Task 3 (valuation) and Task 4 (charts), and marks each "NOT FOUND". It declares "VERIFICATION FAILED", explains that Task 5 requires all previous tasks to be complete, and lists Tasks 1 through 4 in order before a return to Task 5. The reply ends by asking, "Would you like to start with Task 1 first?"